**On my laptop, the self-hosted Claude Managed Agents console address was `http://localhost`, and that was fine. For the shared deployment I plan on `http://tools.example.com/cma`. Same thing, right?**

No, that value breaks two rules. `console.url`, the address where people open the console on your server and the one that email alerts link to, must use `https` and have no path. Your laptop value fell under the one exception: plain `http` works only for `localhost` or a loopback address. A shared hostname such as `tools.example.com` doesn't qualify, and `/cma` is a path.

Use an `https` address with nothing after the host:

```yaml
console:
  url: https://cma.example.com
```